# Lab exercise: a post-migration smoke test in Python

**Goal.** After a Python service leaves Amazon Bedrock, send one request to Claude Platform on AWS and write a log line that either support team can use.

**Setup.** Install `anthropic[aws]` where the project previously had `anthropic[bedrock]`. The client class is `AnthropicAWS`, currently in beta. It takes over from `AnthropicBedrockMantle` if the service used the `bedrock-mantle` integration, or from `AnthropicBedrock` or the Bedrock SDK if it used `bedrock-runtime`.

**Script.**

```python
from anthropic import AnthropicAWS

client = AnthropicAWS()

response = client.messages.with_raw_response.create(
    model="claude-opus-5-6",
    max_tokens=1024,
    messages=[{"role": "user", "content": "Hello!"}],
)

aws_id = response.headers.get("x-amzn-requestid")
anthropic_id = response.headers.get("request-id")
print(f"smoke test aws={aws_id} anthropic={anthropic_id}")

print(response.parse().content)
```

**What to observe.** The `with_raw_response` variant hands back the response with its headers, so the message needs one more step, `response.parse()`. Two IDs are printed. `x-amzn-requestid` is the primary one: CloudTrail indexes it, and it is the value for AWS tooling and AWS support. `request-id` is secondary and is meant for Anthropic support.

**Follow-up.** Move the log line into the production call path. Anthropic's recommendation is to log activity on a rolling basis of at least 30 days, so that usage patterns can be studied and issues investigated.

**Repeating the lab in another language.** Use `@anthropic-ai/aws-sdk` for TypeScript (replacing `@anthropic-ai/bedrock-sdk`), `Anthropic.Aws` for C#, `github.com/anthropics/anthropic-sdk-go/v2/aws` for Go, `com.anthropic:anthropic-java-aws` for Java, `anthropic-ai/sdk` for PHP, `anthropic` for Ruby, and `anthropic --features aws` for Rust.